Two things can go wrong with an MCP server partway through a Claude Code session: it can drop its connection and not return before automatic reconnection gives up, or its sign-in can expire. Release 2.1.273 of Claude Code addressed the messaging for both cases. The lost connection gained a notification, and the expired sign-in error gained instructions for re-authenticating. In each case the user is pointed to the same command, `/mcp`.